**How a Managed Agents event stream works in the Ruby SDK**

A Claude Managed Agents session reports its activity as events delivered over SSE (server-sent events). In Ruby, the session methods live under the beta namespace. `client.beta.sessions.events.stream_events(session.id)` returns a stream, and `stream.each do |event| ... end` consumes it one event at a time.

Order matters at startup. A stream carries only the events that happen after it has been opened, so the program opens it first and sends the `user.message` second. The sending method is `send_`, whose trailing underscore keeps it from shadowing `Kernel#send`.

```ruby
stream = client.beta.sessions.events.stream_events(session.id)

client.beta.sessions.events.send_(
  session.id,
  events: [{
    type: "user.message",
    content: [{type: "text", text: "Summarize the repo README"}]
  }]
)

stream.each do |event|
  case event.type
  in :"agent.message"
    event.content.each { |block| print block.text }
  in :"session.status_idle"
    break unless event.stop_reason.type == :requires_action
  in :"session.status_terminated"
    break
  else
    # ignore other event types
  end
end
```

Each event's `.type` is a Ruby Symbol. The branches therefore match `:"agent.message"` and never the string `"agent.message"`. The closing `else` branch passes over every type that the program has no use for.

What the agent says arrives in `:"agent.message"` events. Their `content` is a list of blocks, and printing `block.text` for each block writes out the reply.

Two events above can end the loop. A `:"session.status_terminated"` event always does. A `:"session.status_idle"` event does so only when its `stop_reason.type` is something other than `:requires_action`, which signals that the session is waiting on the developer's code. This short loop shows structure only: a complete one also has a tool-use branch that answers calls paused for approval.